When PayPal is the connector, the content-strategy skill in Anthropic's Small Business plugin has Claude fetch merchant transactions via `list_transactions`. The skill includes a rule for rate limits: Claude pauses 30 seconds and retries once. If the request is still blocked, Claude offers the owner two ways forward, which are switching to QuickBooks or Square, or continuing with the historical data already pulled.